**Q: I ran `/claude-api latency-optimize` unattended overnight. This morning my app's code is identical and all I have is patch files. Where did the work happen?**

It happened in a copy. When you're away, `/claude-api latency-optimize` leaves the application's files as they were. It copies your Claude API project into a temporary directory that the session can already write to, then makes and times each change there. It doesn't create a new branch for this.

Every change comes back as a patch file, and that includes the timing code written to take the measurements. Your untouched code and the set of patches are the expected outcome. Review the patches against the reported results and apply the ones you want.